**No events arriving from Zoom Contact Center on iOS. Likely cause?**

Look at the listener. In the fast decision tree of the Contact Center iOS runbook, which ships with the partner-built Zoom plugin in anthropics/knowledge-work-plugins, missing events point to a listener that was registered too late or that detached unexpectedly. For the timing question, compare your code with the runbook's lifecycle order: get the channel service and register listeners or delegates before taking actions. One of the runbook's quick probes is also relevant, which is checking that listener callbacks fire on switch and end events without stale state.